**Finding the code behind a surprising query**

Your database tool receives an odd SQL statement during programmatic tool calling on the Claude API, and you want to read the script that issued it. The script lives in the `input.code` of a `server_tool_use` block, and that block has an `id` such as `srvtoolu_abc123`. Look for the same string on the `tool_use` block that carried the statement, under `caller.tool_id`. If the block shows `{"type": "direct"}` instead, the call was a direct one and no script produced it.

```json
"caller": { "type": "code_execution_20260120", "tool_id": "srvtoolu_abc123" }
```